Generating a signing secret is the step that makes Anthropic's calls to a Claude Enterprise organization's AI security server verifiable. After the secret exists, every call carries a signature made according to the Standard Webhooks specification, and the server can check it to establish that the call came from Anthropic. The calls in question are HTTPS `POST` requests to the configured endpoint, with the conversation transcript in the body, and they are how Inference hooks ask for an allow or deny verdict.